**Where `user_profile_id` can't be set**

`user_profile_id`, the parameter of the Claude API's beta Update Workspace method (`POST /v1/organizations/workspaces/{workspace_id}`) that attaches a user profile to a Workspace, has two exclusions. It can't be set on a Workspace whose External Key (its customer-managed encryption key configuration) isn't bound to that same user profile. It also can't be used on the default Workspace, which can't have a user profile.